**Effort on Claude Platform: one dial for token spending**

Claude Platform's effort parameter sets how many tokens a Claude model spends on a response. A developer can keep a single model and move it between thorough and economical behavior. Raising the level buys more capability with more tokens. Lowering it trades away some capability in return for faster and cheaper responses.

The setting reaches every token that Claude outputs. Text answers and explanations are covered, as are tool calls with their function arguments, and thinking whenever thinking is active. For that reason effort is useful whether or not a request involves thinking. In an agent loop, lower effort shows up as fewer tool calls, each of them terser.

There are five levels. Three of them cover a wide range of ordinary work:

- `low` is the most efficient. It saves many tokens at some cost in capability and suits simpler tasks where speed and price matter most, such as subagents.
- `medium` saves a moderate number of tokens and fits agentic tasks that must balance speed, cost and performance.
- `high` uses as many tokens as excellent results require, for complex reasoning, difficult coding problems and agentic tasks.

Above these sit `xhigh` and `max`, which most but not all effort-capable models accept.

A level is a behavioral signal and not a strict token budget. A request at `low` does not forbid reasoning: Claude still thinks when a problem is difficult enough, only less than it would at a higher level. On models where adaptive thinking is available, effort is the recommended control for how deeply Claude thinks.